A freelance growth consultant prefers that her software not report how she uses it. After connecting her outreach account to Claude, she reads that every tool call sends a small usage event, and she wants to switch that off.

In the La Growth Machine extension for Claude, usage analytics are opt-out, so events are sent until the user turns them off. La Growth Machine (LGM), a multichannel sales outreach platform, gives two ways to do it in its listing. She can enable the "Disable usage analytics" toggle, or she can set this value:

```
LGM_DISABLE_TELEMETRY=true
```

Either one stops all analytics requests. While analytics are on, the listing says each event contains only the event name and the tool name, with no conversation content and no lead or message data.